**Spec sheet: the Field monitor quickstart for Claude Managed Agents**

| Item | Value |
|---|---|
| Use it for | A weekly what-changed brief on one topic in a fast-moving technical field |
| Console key | `field-monitor` |
| `metadata.template` in `agent.md` | `field-monitor` |
| Toolsets | `agent_toolset_20260401` and an `mcp_toolset` for the Notion MCP server |
| Deployment name | `Weekly field digest` |
| Spending limit | $5 |

**Workflow.** The agent's prompt numbers five steps:

1. Search for posts on the topic within the window.
2. Group them into clusters by theme.
3. Write up every cluster.
4. List the people who drove the most discussion.
5. Write a dated digest page to Notion, under the team's field-watch database.

**Tools.** Both toolsets are entries in the `tools` list of `agent.md`:

```yaml
tools:
  - type: agent_toolset_20260401
  - type: mcp_toolset
    mcp_server_name: notion
```

**Deployment layout.** A deployment is the configuration that runs the agent. The file `deployment-weekly-field-digest.yaml` has seven keys at its top level, in this order: `name`, `agent`, `environment_id`, `vault_ids`, `initial_events`, `schedule`, `budget`.

**Budget.** The final key reads:

```yaml
budget:
  type: limit
  max_list_cost:
    currency: USD
    amount: "500"
```

`currency` and `amount` sit inside `max_list_cost`, and the amount is written as a quoted string. The unit is cents in Managed Agents budgets, which is why `"500"` with `USD` equals $5.